**Questions for IT and Finance Reviewers Evaluating Major**

Major is a Claude-powered platform for building internal apps, workflows, and agents. The answers below reflect what its Claude Marketplace listing states.

**Which systems can Major connect to?**
It connects to tools the company already has: a CRM (customer relationship management system), chat, a data warehouse, a database, and others.

**Where are the credentials for those connections held?**
They are kept server-side.

**How does IT control the platform?**
Role-based access, per-tool permissions, and SSO/SCIM (single sign-on and System for Cross-domain Identity Management) give IT control over what gets built and who uses it.

**Can Anthropic bill the Claude usage?**
Yes, through linked billing, which Major supports in beta. A company can link its Claude Platform organization in Major if Anthropic bills that organization directly. Once it is linked, Anthropic bills the company for the Claude usage in Major.

**Does an existing Anthropic commitment apply?**
With linked billing, a company can use an existing Anthropic commitment. Paying as you go is the other option.

**Do all credits apply?**
No. The listing warns that some credits can't be used.

**Is Major's subscription part of the Anthropic bill?**
No. Linked billing concerns Claude usage, and any subscription Major charges is billed separately.

For IT, the points to review are the connections, the server-side credentials, and the three access controls. For finance, they are direct billing by Anthropic, the beta status of linked billing, the limit on credits, and the separate subscription.